A finance analyst at a software company is about to present AI costs by cost code. He knows that the support team talks to Claude in Slack and that a data team calls Claude from its own application, and he wants to know whether the breakdown includes them.

It doesn't. Project tags in Claude Enterprise, a beta feature announced on November 6, 2026, group most project spend by a charge code or similar value, but some products aren't covered. Those include Claude Code on the web, Claude in Slack, Claude in Chrome, and the Claude API. What tags do cover is chat and Cowork in a project, plus Claude Code in the terminal or on desktop once `attributionProject` is set in settings.json. The analyst should label his breakdown as partial and name the uncovered products.